Zero output tokens and a thinking budget cannot share one Claude Messages API request. The budget has to be at least 1,024 tokens and lower than `max_tokens`, and a request that sets `max_tokens` to 0 is not permitted to carry one. Because of this, cache pre-warming is unavailable whenever a request uses `budget_tokens`, the setting that defines the deprecated extended thinking mode.